**Q: What controls does the Tavily plugin for Claude Code give me for narrowing or tuning a web search?**

There are three kinds. The first is filtering, by domain and by time range, which narrows results to particular sites or to a particular period. The second is search depth: the plugin offers multiple depths, running from ultra-fast at one end to advanced at the other. The third is topic specialization, with queries for three topics: general, news and finance. A question about recent headlines suits the news topic, for example, while one about markets suits finance. The Tavily listing in the Claude marketplace names all of these among the plugin's key features.